A materials lab keeps months of experiment notes in long Claude Fable 5.2 conversations. Follow-up questions are cheap until a scientist rewords the assistant's standing instructions, and then the next request's input cost jumps. The lab's developer wants to know whether a jump that large is expected.

It is. When a change invalidates Claude's prompt cache, the affected part of the prefix is billed as a cache write instead of a cache read. Writing to the 5-minute cache costs 1.25x the input price. The read price depends on the model, and on Claude Fable 5.2, Claude Mythos 5.2, Claude Fable 5.1 and Claude Mythos 5.1 it is 0.025x the input price. Dividing 1.25 by 0.025 gives 50: at list prices, each rewritten token costs 50 times what reading it would have.

That ratio belongs to these four models; others read the cache at different prices.